**Q: For an internal Zoom meeting client built on Electron, the desktop app generates the SDK JWT itself, right?**

No. In the "desktop internal meeting client" scenario from the Meeting SDK Electron skill of the Zoom plugin (in Anthropic's knowledge-work-plugins repository), the backend mints the SDK JWT, the JSON Web Token for the SDK. The outline has four parts. The user signs in to your app, and your backend mints the token. The Electron app's job is to embed join and start for scheduled meetings. Controllers then handle mute, video, chat and share.